**Matching a model ID against the Console agent builder's supported list**

Choosing a model is part of the first field in the Claude Console's builder for Claude Managed Agents, together with the system prompt, which is written in a full-width editor. The remaining fields cover MCP servers, tools and skills. When a teammate proposes a model by its ID, a short lookup settles whether the builder supports it.

**Find the family in the ID, then look for an exact match.** Twenty IDs are supported.

- *Opus, seven IDs:* `claude-opus-5-6`, `claude-opus-5-5`, `claude-opus-5`, `claude-opus-4-8`, `claude-opus-4-7`, `claude-opus-4-6`, `claude-opus-4-5-20251101`
- *Sonnet, four IDs:* `claude-sonnet-5-6`, `claude-sonnet-5-5`, `claude-sonnet-5`, `claude-sonnet-4-6`
- *Mythos, four IDs:* `claude-mythos-5-2`, `claude-mythos-5-1`, `claude-mythos-5`, `claude-mythos-preview`
- *Fable, three IDs:* `claude-fable-5-2`, `claude-fable-5-1`, `claude-fable-5`
- *Haiku, two IDs:* `claude-haiku-5-5`, `claude-haiku-4-5-20251001`

**Read the endings carefully.** Only two of the twenty carry a date suffix, `claude-opus-4-5-20251101` and `claude-haiku-4-5-20251001`. One has a word where the others have a version number, `claude-mythos-preview`.

**Confirm the platform.** Managed Agents is offered on the Claude API and on Claude Platform on AWS, and its status is beta in both places.

**Remember that the model does not change the release stage.** The Console agent builder is in beta whichever of the twenty models is selected, so an agent on `claude-opus-4-6` and an agent on `claude-fable-5-2` are both built with a beta tool.